A dropped stream, a restarted process, a tool error or a failed send can all happen to a Claude Managed Agents client that runs custom tools. A TypeScript loop that reads a single stream and awaits every call inline does not recover from the first two, and it halts on the last two. Surviving all four calls for a design that derives the state of each call from the session's own events. That design is the reference custom tool loop, which requires `@anthropic-ai/sdk` 1.19.0 or later.